**`./tools/*.json` in an agent's `tools` list**

`./tools/*.json`, listed under a Claude API agent's `tools`, tells `ant apply` (`ant` CLI 1.30.0 or later) to read the matching files and insert their contents at that spot in the list. Here a path or glob names YAML or JSON files, not resources, and each file may hold one tool or a list of tools.

```yaml
tools:
  - type: agent_toolset_20260401
  - ./tools/*.json
```

Store them in a subdirectory like `agents/tools/`. The command refuses to insert a file it would also read as an agent.